**If one of our exports fails to load, Claude for Manufacturing just drops it from the Sources table at the top of the page, right?**

No, it stays visible. That table is the freshness banner, which lists each data source behind an export-based page, and the plugin's artifact style guide says it is never rendered empty. A source that could not be read appears as a row with a status, not as an omission. Problem sources are also made prominent: one that is stale or missing takes a `--critical` or `--warn` pill and is listed first. The guide's example of such a pill is:

```html
<td><span class="status status--critical">19 days stale</span></td>
```